**Q: Our admin controls plugins and hasn't made the Design plugin available. I assume that blocks me from doing interview synthesis in Claude Cowork until they do?**

It doesn't block you. The Design plugin is a starting point for Claude Cowork, not a requirement. It bundles skills for research synthesis, handoff specs, design critique and accessibility review, and its research skill comes already structured to cluster observations and pull supporting quotes. When your admin manages plugins and this one isn't available yet, skip it. A plain prompt that asks Claude to cluster your transcripts into 5-7 themes, support each with 2-3 verbatim quotes attributed to participant ID, and close with open questions works without the plugin installed.